**Listing a plugin that lives outside the marketplace repository**

An organization may want its git-hosted marketplace for Claude Desktop on 3P to offer a plugin whose code is kept in another repository. This works for repositories on `bitbucket.org`, `gitlab.com`, `github.com`, or the same git host as the marketplace. The administrator points the plugin's `source` at that repository, and if someone outside the organization controls it, also sets `sha` on the `source` to a full commit SHA.